**The November 8, 2026 cutoff for plugin pins**

November 8, 2026 is the date that determines how to treat a pin made with the Claude Enterprise Plugins API. A pin is the chosen version of an organization-owned plugin. One that was set through the API before that date should be regarded as if it had been set in claude.ai, which means a version an administrator saves in claude.ai might be served without anyone choosing it. To replace such a pin, set the version you want served with `POST /v1/organizations/plugins/{plugin_id}`.